**Where to begin a stress run**

A new support engineer, Wei, is told to "hammer the search tool a bit" on the team's Model Context Protocol (MCP) server. He has the MCP Inspector available and doesn't know where the starting point is.

Load testing in the MCP Inspector can be started in three ways:

- **Web client:** choose the **Load test** button on a tool, on the Tools screen.
- **CLI:** pass `--method tools/call --load`. The command connects, runs and disconnects.
- **mcpdo:** use `tools/call --load` against a connection that is already open. The run takes place inside the daemon.

The choice depends on what Wei already has. With the server open in a browser tab, the button is closest. For a self-contained command that leaves no connection behind, the CLI fits. If an mcpdo connection to the server is open, he can reuse it.